`modernize-review` is a command in the code-modernization plugin for Claude Code, kept in the GitHub repository anthropics/claude-plugins-official. It asks a person to confirm or correct the business rules in `analysis/$system/BUSINESS_RULES.md` that depend on judgement, where `$system` is the name of the system being modernized. Each answer is recorded so that the plan and the build honor it. The command's frontmatter declares its arguments:

```
argument-hint: <system> [flagged|p0|all]
arguments: system scope
```

The first argument names the system, and the optional second one, the scope, selects which rules to review.